**Settings that turn off server-side auto mode checks**

`CLAUDE_CODE_AUTO_MODE_SERVER=0` and `CLAUDE_CODE_DISABLE_EXPERIMENTAL_BETAS=1` both turn off auto mode's server-side checks, so remove them from Claude Code self-hosted runners (public beta, Team and Enterprise plans) before February 16, 2027. If a gateway or cloud provider needs the betas variable, keep it and add `CLAUDE_CODE_AUTO_MODE_SERVER=1` to the runner's environment, or to managed settings if the betas variable is set there. That override doesn't work for sessions calling the Anthropic API directly or through `HTTPS_PROXY`.

```
CLAUDE_CODE_DISABLE_EXPERIMENTAL_BETAS=1
CLAUDE_CODE_AUTO_MODE_SERVER=1
```